**Getting the domain and token after programmatic MCP tunnel setup**

Once provisioning finishes, an MCP tunnel deployed with Docker Compose needs two values in the shell: the domain, which goes into the proxy config, and the token, which the cloudflared container takes from the environment. With programmatic access on Claude Platform, where MCP tunnels are in research preview, both are already on disk because the setup component that provisioned the tunnel saved them under `data/`. From the `mcp-tunnel/` directory, read the domain out of `data/tunnel-domain`:

```bash
export TUNNEL_DOMAIN=$(sudo cat data/tunnel-domain)
```

Then read `data/tunnel-token` and bring the containers up:

```bash
export TUNNEL_TOKEN=$(sudo cat data/tunnel-token)
docker compose up -d
```